The `external_key.failed` and `external_key.recovered` events of Claude Platform organization webhooks (beta) have no test version. These events concern customer-managed encryption keys, and the one thing that starts them is a real refusal from your key management service (KMS) when Anthropic tries to use a key. Until your KMS actually refuses Anthropic, an endpoint subscribed to them receives neither event.